**Showing operators a translated explanation**

A cruise line's crew-IT dashboard runs in four languages. When logging someone out of Claude fails, the developer wants a translated explanation on screen, but the status 400 alone has several possible causes.

Errors from the Claude Enterprise Admin API's beta endpoint `POST /v1/organizations/users/{user_id}/sign_out` follow the standard Claude API error shape, with the specific code in `error.details.error_code`:

```json
{
  "type": "error",
  "error": {
    "type": "invalid_request_error",
    "message": "...",
    "details": {
      "error_code": "cannot_sign_out_primary_owner"
    }
  },
  "request_id": "req_018EeWyXxfu5pfWkrYcMdjWG"
}
```

The dashboard can use that field as its translation key. `cannot_sign_out_primary_owner` means that the member is the organization's primary owner, and `organization_not_enrolled_in_beta` means that the endpoint isn't available to the organization. Both arrive with status 400. A 400 also occurs when the `anthropic-beta` value is omitted or the path `id` doesn't start with `user_`, so the dashboard needs a fallback text.